"Helps with docs" is how Marcus, a technical writer, summed up the instructions he packaged for Claude Code. A colleague read the line and asked what it meant: writing docs, proofreading them, or checking links?

Claude faces the same problem. Marcus's package is an Agent Skill, and the summary is the `description` field in the frontmatter (the YAML block at the top of SKILL.md), which Claude uses to decide whether the skill is relevant. A person told "your job is to help with docs" wouldn't know what to do, and neither does Claude. A good description is explicit and answers two questions: what does the skill do, and when should Claude use it? Marcus rewrites his with one sentence for each:

```yaml
---
name: docs-proofread
description: Proofreads documentation pages against the team style guide. Use when asked to edit or review a docs page.
---
```